Updating the comment, recording the mark check run for the current head and offering fixes are handled by a job that never sees the model key and never executes code from the pull request. In the pull request review crew from anthropics/claude-quickstarts, that job follows the crew job and carries the write token. Fixes appear as suggested changes or a single stacked pull request when `offer_fixes` is on. Reviewer requests and the `review-crew / people` check are added in enforce mode. `review.yml` calls this job write.